The Ordinal connector for Claude can draft and schedule posts through Ordinal, a LinkedIn-first social media platform for B2B teams. Besides LinkedIn, it covers X, Instagram, TikTok and YouTube Shorts. Images and video for a post can be uploaded from a URL or from the user's computer. The connector's listed tools include `ordinal_create_post`, `ordinal_create_upload` and `ordinal_get_upload`.